**What a successful file metadata request gives back**

Code that needs a file's name, MIME type or byte size from the Claude API can find them in the fields `filename`, `mime_type` and `size_bytes`, as the example 200 response of `GET /v1/files/{file_id}` shows. That same example also carries `id`, `type`, `downloadable`, and two timestamps, `created_at` and `expires_at`. The Get File Metadata endpoint delivers this description as an object of the type `FileMetadata`.